**Worked example: tracing three models across platforms for a browser agent**

A consultancy writes browser agents with the TypeScript SDK's browser toolset, the beta class that connects Claude to a browser driver through the Messages API. Three clients each ask for a particular model, and the job is to work out where each agent can run.

*Claude Opus 5.6.* Both Google Cloud offerings (Claude Models on Google Cloud, Anthropic managed and Google managed) and Microsoft Foundry (hosted on Anthropic) share the Claude API's 14-model list, which includes it. Claude Platform on AWS lists it too. Amazon Bedrock and Microsoft Foundry (hosted on Azure) do not.

*Claude Mythos 5.1.* It appears on the shared 14-model list and on Amazon Bedrock. Claude Platform on AWS is out, since that platform's list has no Mythos model, and so is Azure-hosted Foundry.

*Claude Sonnet 5.6.* Amazon Bedrock is the only supported platform that omits it.

These answers come from the shared list and three shorter ones, all beta through the Messages API:

| Platform | Fable | Mythos | Opus | Sonnet | Haiku |
| --- | --- | --- | --- | --- | --- |
| Claude API, both Google Cloud offerings, Foundry (hosted on Anthropic) | 5.2, 5.1, 5 | 5.2, 5.1, 5 | 5.6, 5.5, 5, 4.8 | 5.6, 5.5, 5 | 5.5 |
| Amazon Bedrock | 5.1, 5 | 5.1, 5 | 5.5, 5, 4.8 | 5.5, 5 | 5.5 |
| Claude Platform on AWS | 5.2, 5.1, 5 | none | 5.6, 5.5, 5, 4.8 | 5.6, 5.5, 5 | 5.5 |
| Foundry (hosted on Azure) | none | none | 5.5, 5, 4.8 | 5.6, 5.5, 5 | 5.5 |

The table holds equally for the SDKs' computer toolset, and for Python as well as TypeScript.